Once an earlier release replaces self-hosted Claude Managed Agents 0.20.0 through a redeploy, it has no way to serve Files API outputs. A team that wants to keep an agent's generated report, for instance, must fetch it while 0.20.0 is up: halt new work for agents, wait for sessions to end, and download what is needed. Clients need a change afterward too, because the earlier release can reject one beta they send. That beta is `self-hosted-files-2026-12-09`.